Sometimes a C# application must call the Claude API with one particular key, for example a key held in a variable named `MY_API_KEY`. Only in that kind of case should the key be passed explicitly to the Anthropic SDK, and even then it is loaded at run time, never hardcoded. The loaded value goes into the object initializer of `AnthropicClient`, through its `ApiKey` property:

```csharp
AnthropicClient client = new() {
    ApiKey = Environment.GetEnvironmentVariable("MY_API_KEY") ?? throw new Exception("MY_API_KEY is not set")
};
```